# Troubleshooting: an MCP connector beta header that differs across platforms

**Situation.** An application calls remote Model Context Protocol (MCP) servers through Claude's MCP connector on the Messages API. It was built on the Claude API with the beta header `mcp-client-2026-09-15`, and the team now wants the same code on Claude Platform on AWS or Microsoft Foundry.

**What to check first.** The Messages API requires a beta header for the MCP connector, and the listed values depend on the platform:

| Platform | `mcp-client-2026-11-21` | `mcp-client-2026-09-15` | `mcp-client-2025-11-20` |
| --- | --- | --- | --- |
| Claude API | Yes | Yes | Yes |
| Claude Models on Google Cloud (Anthropic managed) | Yes | Yes | Yes |
| Claude Platform on AWS | Yes | Not listed | Yes |
| Microsoft Foundry | Yes | Not listed | Yes |

**Fix.** Switch to `mcp-client-2026-11-21` or `mcp-client-2025-11-20`. Either value is listed for all four platforms, while `mcp-client-2026-09-15` appears only for the Claude API and the Anthropic-managed Google Cloud offering.

**What is probably not the cause.** The model is unlikely to be the obstacle, because the connector is available in beta for all models through the Messages API on each of these platforms, Foundry included.

**Related traps.** Do not fall back to `mcp-client-2025-04-04`. That version is deprecated; it placed a `tool_configuration` object inside each server definition, and migration moves those settings to an MCPToolset (`mcp_toolset`) in the `tools` array. Also note that moving the MCP work to Claude Managed Agents is an option on Claude Platform on AWS, where it is in beta, but Managed Agents support for the connector is not listed for Microsoft Foundry.